**Worked example: a bench scientist divides the work with AI**

Consider a bench scientist who has never used AI. She fits the audience of AI Fluency for Scientists (beta), a Claude Academy course for working life scientists in bench, computational or clinical roles that assumes no AI experience.

She reaches the lesson "See how scientists are using AI." It teaches that across ideas, data gathering, analysis and writing, work moves back and forth between scientist and AI, and that the scientist decides who takes which step.

The lesson illustrates this with a five-turn exchange, offered as an example and not as data from Anthropic's report on how researchers use Claude. Applied to her case, she begins by noticing a surprising result. The AI proposes possible explanations. She discards the weak ones and adds what only she knows. The AI then argues against the explanation she favors, and she picks the question worth pursuing.

Next she tries the lesson's exercise. In a new chat on claude.ai she names her field and asks Claude to choose a real task for each of the four kinds of work, diagram its workflow, label every step and suggest whether she or the AI should do it. She then looks for one AI step she would keep and one step of hers she would gladly hand over. Either choice is acceptable, since the exercise has no right answer.

Later in the course, "Build good habits for working with AI" gives her seven habits for getting better results. They carry over to any task and any AI tool, and the thinking and decisions remain hers.